Authenticating an MCP (Model Context Protocol) server without opening Claude Code's interactive `/mcp` menu became possible on June 22, 2026, in release 2.1.186. For users connected over SSH, the release supplied `--no-browser` stdin redirect support to finish the process. The two CLI commands take the server's name, one to log in and one to log out:

```
claude mcp login <name>
claude mcp logout <name>
```